**My MCP tunnel page shows only a "Tunnel token". Which leak steps apply?**

*I'm an Owner in Claude Enterprise handling a leak on a research preview MCP tunnel in claude.ai. There's no banner and no **Beta token**, just something labeled **Tunnel token**.*

That label appears when your organization doesn't have access to MCP tunnels. It takes the place of the banner or **Beta token**. Choose the response by what the page lets you do with the token:

* If you can show its value, follow the steps for a tunnel marked "This is a beta tunnel", which end in archiving it permanently.
* If rotating is your only option, follow the steps for a **Beta token**. In those steps, an exposed token is rotated by an Owner, which disconnects the tunnel clients using it.